EFS, short for Enterprise Frontier Safeguards, carries beta status and is made available under the agreement that a company has with Anthropic. For companies applying on Claude Platform, Claude Platform on AWS, or Claude Models on Google Cloud (Anthropic managed), examples of that agreement are the Internal use only terms, the Commercial Terms of Service (https://www.anthropic.com/legal/commercial-terms), and the Service Specific Terms (https://www.anthropic.com/legal/service-specific-terms).